A contractor's assignment at an engineering firm is over, and a developer is writing the Go step that takes her out of an access group. He copies his line for adding a member, changes the method name and body type, and leaves the group ID as the string argument. It compiles, because both IDs are strings, but the argument is wrong.

In the Anthropic Go SDK, the beta method `client.Beta.Organization.RBACGroups.Members.Remove` removes a member from an RBAC (role-based access control) group. Its positional string argument is `userID`. `Members.List` and `Members.Add` take `rbacGroupID` in that position, and `Remove` is the exception.

```go
// client: the SDK client; ctx: a context.Context
// body: anthropic.BetaOrganizationRBACGroupMemberRemoveParams
removed, err := client.Beta.Organization.RBACGroups.Members.Remove(ctx, userID, body)
```

The request is DELETE /v1/organizations/rbac_groups/{rbac_group_id}/members/{user_id}, and the result is a `*anthropic.BetaDeletedRBACGroupMember` plus an `error`.